Claude Mythos 5 is an Anthropic model offered separately from Claude Fable 5 and intended for defensive cybersecurity workflows. Its specifications and pricing match those of Claude Fable 5, which has a 1M-token context window and costs $10 per million input tokens and $50 per million output tokens. Access is restricted: only organizations verified through one of Anthropic's verification programs can use Claude Mythos 5. The Cyber Verification Program is one such program.